**What Claude apps gateway reads from Secret Manager, and the role it needs**

The example deployment of Claude apps gateway on Google Cloud (illustrative, not supported for production) stores its configuration and credentials as secrets. The JWT signing key, generated with `openssl rand -base64 32`, becomes `gateway-jwt-secret`. The OAuth client's secret from Google Cloud Console becomes `gateway-oidc-client-secret`. The Cloud SQL connection URL is saved as `gateway-postgres-url`, and the whole `gateway.yaml` file as `gateway-config`. Access to all four comes from giving the `claude-gateway` service account the role `roles/secretmanager.secretAccessor`.